**Inheriting a Messages API codebase and about to rely on Claude's thinking. Which request patterns should I search for because they clash with it?**

Search for three. The first is a forced tool call, where the request makes Claude call a tool. The second is a prefill, where your code supplies the opening of Claude's reply. With either one, thinking gets skipped or the request comes back as an error, so you lose the reasoning step that Claude normally works through before answering, or you lose the response.

The third pattern is code that sets a different `type` in the `thinking` object from one request to the next. That change hurts prompt caching: messages you had cached will miss. Keeping the thinking type steady across a conversation's requests avoids that particular miss.